Earnings came out this morning, and a stock analyst covering retailers owes her portfolio manager a one-slide summary by noon. She has to read the results, refresh her spreadsheet and put the conclusions on a slide, and she expects at least one input to change before she is done.

Her morning closely matches the example Anthropic gave when it announced Claude working across Excel and PowerPoint in "Cowork and plugins for finance". In that example, an equity analyst asks Claude to analyze earnings, update a financial model and build a summary slide, all without switching tools. Claude carries context between the two apps, so the slide and the model belong to one task. For the late revision she expects, Anthropic states: "When inputs change, Claude automatically updates the rest of the workflow." The feature was announced as a research preview.